`pandadoc-contract-register` is a skill in the PandaDoc plugin for Claude. The plugin's marketplace listing says it builds a register of signed contracts together with their key terms, namely the counterparty, dates, value and negotiated provisions. It takes these terms from the metadata that PandaDoc has extracted, and it labels each value in the register with how confident that value is.